**Q: Our network team thinks the built-in browser in Claude Desktop 3P fetches pages from some remote server, so our web filtering wouldn't catch it. True?**

No. In Claude Desktop on third-party (3P), pages in the built-in browser (the **Browser** pane in tasks and Code sessions) load directly from the user's device. Your network's proxy, firewall, and DNS filtering therefore apply to them.

Since your firewall is in the path, remember one entry: allow `releases.claude.com`, which the app needs for its site safety check. If the app can't complete a check, users can keep browsing the site, but Claude can't read or act on it.